A support team lead wants Claude to summarize overnight tickets every morning without her laptop being involved. When she tries to set it up, claude.ai answers "Scheduled tasks are off for your organization", followed by a sentence about her admin. A colleague gets "Routines are off for your organization" instead.

Both messages mean the same thing: cloud scheduled tasks, which claude.ai calls scheduled tasks or routines, are off for the organization, so members can't create or run them. Local settings, environment variables, and CLI flags can't turn them on.

She should ask her Team or Enterprise Owner whether they can turn on the toggle labeled **Scheduled tasks**. It is at **Organization settings > Capabilities > Remote sessions**, on the page claude.ai/admin-settings/capabilities.